A successful restart is no proof that a self-hosted Claude Managed Agents server came back up under Docker Compose, since the command succeeds whether or not the server can start. After changing the settings file, go to the directory that contains it and restart the `cma-server` service with `docker compose restart cma-server`. The real confirmation is the word `healthy` in the output of this command:

```bash
docker compose ps cma-server
```